Zero data retention (ZDR) adds a third step to Claude API user profile setup, but only if you offer it to your end customers in promptable offerings on certain models. End customers are customers who use Claude through your product or platform. The step has an order. First, accept terms that cover their traffic. Then check which end customers are eligible and split your traffic into workspaces.